Google Merchant Center - Automations.app, a plugin in the Claude marketplace on claude.com, includes 9 skills, and its listing describes them as instruction-only. The plugin itself is listed for auditing product feeds, diagnosing disapprovals and missing free-listing visibility, and prioritizing catalog, shipping and promotion fixes, with Merchant Center exports or authorized read-only reports as the material it works from.